**Q: I was browsing the Claude marketplace and ran into something called ADLC. Is that a plugin, and what do the letters mean?**

Yes, ADLC is a plugin. It appears among the plugins listed in the Claude marketplace on claude.com, at https://claude.com/marketplace/plugins/adlc. The four-letter name stands for Agentforce Agent Development Life Cycle, and the listing gives that full phrase directly under the short name. Its one-line description reads: "Agentforce Agent Development Life Cycle — author, discover, scaffold, deploy, test, and optimize .agent files". If you see either "ADLC" or "Agentforce Agent Development Life Cycle" in the Claude marketplace, both refer to this plugin.